**Q: I always assumed that telling Claude to be careful costs only the few tokens in the sentence. How would a diligence instruction inflate a Claude API bill?**

The sentence is cheap, but the work it sets off is not. In benchmark measurements of Claude apps, two diligence instructions raised cost through identifiable mechanisms:

- "Verify twice" produced duplicate lookups and re-deliberation, meaning the same question was reasoned through again. Per-case cost rose 48%.
- "Be maximally thorough" produced tool calls that the task did not need. Per-case cost rose 39%.

Extra actions add up quickly: in one measured breakdown, a single additional tool round added about a third of the per-case cost. Read your own transcripts for repeated lookups and pointless tool calls, trace them to the instruction that asks for them, and re-measure on your eval after changing it.